**How a Word or PowerPoint file is fetched as a PDF**

Getting a PDF version of an Office document involves a redirect: Microsoft Graph points to a host of Microsoft's choosing, and the local Microsoft 365 connector in Claude Desktop on 3P follows it from the user's device. Government clouds should permit the same domain as commercial ones, because Microsoft's endpoint lists for commercial and GCC, GCC High, and DoD tenants all include it alongside SharePoint and OneDrive. The pattern to allow for outbound HTTPS, and the one where the host sits on a commercial tenant, is `*.svc.ms`.